**Why a threaded async app stores the whole conversation**

Storing the conversation on your side is part of using async tools with message threads in the Claude Messages API. The stored copy is what you replay, with the rejected result included, in a new create request (the request that starts a thread). That recovery may be needed for any late result, even right after the thread was last used, and nothing but the failure itself reveals that a thread refuses late results. The failure is a 404 error with the code `thread_not_found`.